**I'm new to token billing. Could someone walk me through the math for a single Claude call?**

Take an illustrative Claude Sonnet 5 call whose Messages API response reports these billed token counts in its `usage` block:

```json
"usage": {
  "input_tokens": 780,
  "output_tokens": 41
}
```

As listed in August 2026, Sonnet 5 cost $2 per million input tokens and $10 per million output tokens. Multiply each count by its own rate and add the two results:

```
780 input tokens × $2 per million = $0.0016
41 output tokens × $10 per million = $0.0004
total = $0.0020
```

That call costs about $0.0020, a fifth of a cent. The figures are rounded and the rates are dated, so use Claude's pricing page for the rates that apply today.